**Q: I've written plenty of `Tool(content)` permission rules in Claude Code. Can I put parentheses on an allow rule for an MCP tool the same way?**

No. For tools that come from an MCP (Model Context Protocol) server, parentheses in a Claude Code permission rule work only when two conditions both hold. The rule must be a deny rule or an ask rule, and it must target one tool. An allow rule fails the first condition, and a rule that covers more than one MCP tool fails the second.

Claude Code reports the mistake with this message:

```
Parentheses in an MCP rule work only in deny and ask rules on one tool
```

If you see it, check which kind of rule you wrote and whether it names a single tool.